**PayPal Sandbox connector**

PayPal Sandbox is the connector included in the PayPal plugin for Claude, the PayPal development plugin listed in the Claude plugin marketplace on claude.com. It connects to the host `mcp.sandbox.paypal.com`. The connector is bundled with the plugin's other components, which include the skills paypal-best-practices and paypal-routing and slash commands such as `/setup` and `/doctor`.